**Q: I opened `agents/starter/agent.py` in the StockPilot workshop and saw TODO comments. I take it I just follow them in order to reach the one correct solution?**

No, the StockPilot workshop says those TODO comments are "questions, not instructions". For each tool, you decide among four outcomes: keep it, replace it with code execution (code-exec), turn it into a skill, or delete it. The 30-minute build is organized as three cycles of observe → diagnose → decide → verify. The workshop does lay out a suggested path through those cycles, but it describes that path as only one possible decomposition and invites you to try a different one if you see it.